**Sample QuickBooks metrics in the report-builder skill**

The report-builder skill in Anthropic's Small Business plugin includes a sample spec with three metrics drawn from QuickBooks. Sales is the sum of invoice totals excluding tax. AR (accounts receivable) aging is open invoices bucketed 0-30, 31-60 and 61+ days past due. Labor percent is payroll expense divided by net revenue.

```
Sales          =  sum of invoice totals, excluding tax   [QuickBooks]
AR aging       =  open invoices bucketed 0-30 / 31-60 / 61+ days past due   [QuickBooks]
Labor percent  =  payroll expense / net revenue          [QuickBooks]
```